`CanAddRef()`, `AddRef()` and `Release()` are the reference-counting methods of a `YUVRawDataI420` video frame in the Zoom Video SDK for Linux. The Zoom plugin's Linux guide in anthropics/knowledge-work-plugins uses them for asynchronous processing. The code first checks whether a reference can be added, adds one, processes the frame in a background thread, and then releases it.

```cpp
// Reference counting for async processing
if (data->CanAddRef()) {
    data->AddRef();
    // Process in background thread
    data->Release();
}
```